`claude-fable-5-2` is the model ID that replaces `claude-opus-5-5` when Messages API code migrates from Claude Opus 5.5 to Claude Fable 5.2. In Python, the edit is one line:

```python
model = "claude-opus-5-5"  # Before
model = "claude-fable-5-2"  # After
```

One step comes ahead of this edit for an organization with a legacy zero data retention (Legacy ZDR) arrangement. It should enable 30-day retention for the workspace, or confirm its eligibility with its Anthropic account team, before doing anything else in the migration.